**Questions and answers for people new to Claude Cowork**

*Why does a colleague at another organization see no separate Cowork, while I do?*
Anthropic is rolling out a unified experience across plans. Where it has arrived, every conversation starts as a chat and Claude calls on Cowork's capabilities when a task needs them, with permission to read, edit and create files you choose. The aim is to finish the task instead of describing how to do it. Until the rollout reaches your account or organization, Cowork sits beside Chat.

*Will Claude take over my screen?*
Only as a last resort. Claude tries your plugins and integrations first and falls back to your browser when needed. According to Anthropic, the order matters because working through a direct integration is quicker and more precise than navigating on screen.

*Does Cowork use more of my allowance than chat?*
It does. Agentic tasks, where Claude acts across many steps, take more capacity than regular chat, as Claude coordinates multiple sub-agents and tool calls to complete complex work. A sub-agent is a specialized agent that handles a specific task end to end.

*Can my organization disable it?*
Admins can toggle Cowork off for the organization in Admin Settings whenever they choose. They can also use role-based access controls to manage Cowork access across teams.

*What should I use for software engineering?*
Claude Code is built for that. It is offered as a terminal tool, desktop app, web interface and mobile app, with integrations for GitHub and for popular IDEs like VS Code and JetBrains.